The Claude Desktop card "This session needs your organization's launcher" is shown under one condition only: a new SSH remote session can use an AWS or Google sign-in on the remote host. The card concerns a session that a launcher started, or one made from such a session. The user can select **New session** in response, and the new session uses the AWS or Google sign-in on the host, provided that the host has one.